A commercial cleaning company's sales lead reports a strong month based on closed deals, while the owner sees far less money arriving. When both the customer system and the accounting system hold a revenue figure, which should a report use?

The report-builder skill in Anthropic's Small Business plugin makes a deliberate choice in its sample pipeline spec, the saved definition of a monthly conversion report. Deal counts and values come from the HubSpot CRM, but revenue realized, defined as invoices paid in the period, comes from the books in QuickBooks:

```
Revenue realized  =  invoices paid in period                [QuickBooks]

Notes:        Revenue realized is deliberately from the books, not the CRM.
              CRM deal values are forecasts; invoices are facts.
```

The reasoning is kept in the spec's Notes field: a deal value in the CRM is a forecast, and an invoice is a fact.